**Q: Can the Inspector V2 leads close a SEP or settle a design debate on their own?**

They can do the first but not the second. In the Model Context Protocol (MCP) Inspector V2 Working Group, the WG Leads act autonomously on three kinds of decisions: meeting logistics and scheduling, prioritization of proposals within the group, and triage and closure of in-scope SEPs. Triage and closure carry a condition, which is that the leads must document their rationale. Technical design within the group's scope is decided by consensus of the Working Group. Approving a new WG Member follows another route, because that authority rests with WG Member sponsors.